**Every missed breakpoint in a Claude prompt costs a cache write, doesn't it? My 1-hour one missed, though the 5-minute one at the end hit.**

That request has no write charge. For mixed cache lifetimes, the Claude API finds three positions: `A` is the last cache hit, `B` is the last 1-hour `cache_control` block after `A` (or `A` itself if none exists), and `C` is the last `cache_control` block. Your final 5-minute breakpoint hit and no 1-hour block follows it, so `A`, `B` and `C` coincide.

The 1-hour write segment (`B - A`) and the 5-minute write segment (`C - B`) are both zero. The entire cached prefix, including the missed 1-hour breakpoint inside it, is billed as a cache read. Writes arise when `B` or `C` lies beyond `A`, and such a position is necessarily a cache miss.